**Are the "Spend by skill" numbers what my company pays for my skills? Today's work isn't in there either.**

No, they are estimates. "Spend by skill", found in Settings > Usage for members on a usage-based Claude Enterprise seat, ranks your skills by estimated spend, and those costs are not the amounts your organization is billed. Today's activity is missing by design, because the section runs from the start of the current month through yesterday.

Two conditions govern whether you see it at all. Both "Spend by skill" and the daily spend by product appear only when the organization is on usage-based billing, and both disappear when the organization turns off Member analytics, the toggle that controls members' usage breakdowns.